# Worked Example: What a Hosts-Only Claude Tag Entry Matches

A domain entry in a Claude Tag Bundle pairs a `match` object, which picks out requests, with an `action` object, which allows or blocks them. Both objects are required when you add an entry through the Claude Tag API (beta, Claude Enterprise organizations only). This example adds two entries that name nothing except a host.

```json
{"match": {"hosts": ["example.com"]}, "action": {"type": "allow"}}
```

```json
{"match": {"hosts": ["example.com"]}, "action": {"type": "block"}}
```

Four list fields can be sent inside `match`: `hosts`, `ports`, `methods` and `path_patterns`. Only `hosts` is mandatory, whichever action you choose. Ports are numbers from 1 to 65,535. For an entry to match, a request must fit at least one item in each of the lists.

The omitted fields take defaults that depend on the action. The allow entry ends up narrow: port `443`, the methods `GET`, `HEAD` and `OPTIONS`, and any path. The block entry ends up broad: all ports, all methods and all paths.

Considering each entry separately:

| Request | Allow entry | Block entry |
| --- | --- | --- |
| `GET` to `example.com`, port 443 | Matches | Matches |
| `POST` to `example.com`, port 443 | No match, method not listed | Matches |
| `GET` to `example.com`, port 8443 | No match, port not listed | Matches |
| `GET` to `api.example.com`, port 443 | No match | No match |

The last row follows from the host forms. A plain name such as `example.com` covers that single host. Writing `*.example.com` would cover `api.example.com` and every deeper subdomain, yet leave out `example.com` itself. The third form, `*`, stands for every host. A host value never includes a scheme, a port or a path.